**Anthropic managed or Google managed, from an observability angle**

*I'm writing an architecture review comparing the two ways to run Claude on Google Cloud. What goes in the OpenTelemetry row?*

One line matches and one differs:

| Offering | Messages API | Managed Agents |
| --- | --- | --- |
| Claude Models on Google Cloud (Anthropic managed) | Available, all models | Available, all models |
| Claude Models on Google Cloud (Google managed) | Available, all models | Not listed |

If your workload consists of Messages API requests, OpenTelemetry availability won't separate the two, since each supports tracing on every model. A roadmap that includes traced Managed Agents sessions points to the Anthropic managed offering, because the Google managed one lists OpenTelemetry support only for the Messages API.